# How to pick an exchange and look up its credential fields with tres-wallets-upload

These are the instructions that the tres-wallets-upload skill, part of the TRES Finance plugin for Claude Code, gives Claude for the first two steps of connecting an exchange account to Tres Finance. Both steps use GraphQL queries sent through the TRES MCP.

**1. Fetch the supported exchanges.** This query returns the authoritative list:

```graphql
query GetAllValidatedExchanges {
  ledgerFilters {
    allValidatedExchanges {
      id
      displayName
    }
  }
}
```

The skill counted 47 exchanges as of its writing, but it says to fetch the list live every time and never to hardcode it.

**2. Present the choices.** Sort the results A-Z by `displayName`. Offer them as a native `<select>` dropdown, either through `ask_user_input_v0` or inline in a `show_widget` form. The layout mirrors the Tres UI, with a "Connection Guidelines ↗" link alongside the label.

**3. Fetch the fields for the selected exchange.** Pass the exchange's `id` value, in lowercase, as `exchangeName`:

```graphql
query ExchangeRequiredFields {
  exchangeRequiredFields {
    requiredFields(exchangeName: "<exchange_id_lowercase>") {
      name
      type
      description
      mapping
    }
  }
}
```

**4. Separate links from inputs.** Not every returned field is something the user fills in. When a field's `mapping` starts with `https://`, it is an integration guide link. Skip it as a credential input and show it as a clickable link. Store the remaining fields for the credential-collection step that follows.